**Q: What's in `BetaWorkLeaseState`?**

`BetaWorkLeaseState` is an object in the Claude API's beta Environments Work endpoints that describes a work item's lease as the server holds it. It has four fields:

- `last_heartbeat` is the RFC 3339 timestamp of the stored heartbeat, or null if there has been none.
- `lease_extended` is a boolean.
- `state` is the current state of the work item.
- `ttl_seconds` is a number giving the TTL (time to live) of the lease.

One place it appears is the `current_state` field in the details of a `heartbeat_precondition_failed` error. There `lease_extended` is always false, because a refused heartbeat does not extend the lease.